Launch plans, client briefing documents and technical solutions are three outputs that Anthropic proposed for work teams using Claude. A launch plan draws on competitive intelligence from the web plus internal product specs, positioning and strategy documents. A sales briefing draws on past correspondence, calendar invitations with meeting notes and recent updates about the prospect's company. An engineering solution comes from reading design documents and system specifications next to external API documentation, implementation patterns and security best practices. All three were offered on April 15, 2025 as uses of Claude's Research feature combined with Google Workspace.